CodeRabbit matches each Claude model tier to task complexity in its planning system, optimizing for cost and latency. Anthropic's May 27, 2026 article lays out the division by tier. Opus drives the orchestration loop and does the higher-level strategic work of understanding the problem and setting overall direction. Sonnet takes that output and sequences it into structured planning steps. Haiku handles narrowly scoped operations like context distillation and targeted tool use.